While tidying her team's setup notes, a coding bootcamp instructor named Leila finds an old message warning that the custom response style she uses for teaching is going away. She is about to spend an afternoon rewriting it some other way.

The feature is Claude Code's output styles, and the warning is stale. Claude Code 2.0.30 (October 30, 2025) did deprecate output styles. It told users to review options in `/output-style` and to use `--system-prompt-file`, `--system-prompt`, `--append-system-prompt`, CLAUDE.md or plugins instead. Five days later, Claude Code 2.0.32 (November 4, 2025) un-deprecated output styles based on community feedback.

The deprecation that prompted the old message was therefore reversed, and Leila does not have to migrate because of it. Development continued afterward: 2.0.41 (November 14, 2025) added plugin support for sharing and installing output styles.